Tier spend caps and self-set spend limits on Claude Platform on AWS do not stop requests at the exact amount. Spend is calculated at list prices and can take about 2 hours to reflect recent usage, so usage can pass the cap or limit before requests begin to fail. Whatever goes over, the overshoot, is billed.